**My Claude eval report has a single "zeros" total. It includes wrong answers, refusals, and a few `schema_enforcement_failed` stops that the app never recovered from. How should I break it up?**

Pull the refusals out into their own metric. A refusal is a graded outcome, not an error, but a zero from declining and a zero from lacking the capability mean different things, so refusal-zeros and capability-zeros shouldn't be summed.

Treat a `schema_enforcement_failed` stop that your app doesn't recover from the same way: grade it as an outcome and track it separately instead of filing it as an error. One extra rule applies to these stops. Whatever partial output came back before the stop never earns a pass.